Last year a sales team renamed its deal stages, and now the enablement manager suspects that reports miss wins recorded under the old label. The roi-attribution skill in the Common Room plugin hunts for every stage name before counting.

It first filters to the opportunity type the user means, since most workspaces are mostly renewals. It reads stage values from a small list (properties `[stage]`, `limit` 50, created in the last 6 months), then repeats `stringListFilter none [stages seen so far]` until nothing returns. It repeats once for an older window, because stage names drift, as when "7 - Closed Won" becomes "Closed Won". To confirm each candidate value, it uses the same filter plus `stringListFilter any [value]`, properties `["recordCount"]` and `limit` 1, and reads `total`.